Fifty is the most active admin API keys that one Claude for Government organization can hold. Only active keys use up that allowance, so revoking a key frees a place for a new one. The cap is shared regardless of access, which means that keys for the Compliance API, keys for the Analytics API, and keys for both are counted together.